# Before and after: an editorial agent's `multiagent` block, annotated

An editor agent on Claude Managed Agents (beta) delegates to a fact checker and a copy editor and consults an advisor model mid-turn. It used the older `coordinator` type, whose `agents` list held the two workers plus an advisor entry. The worker entries, in Python, were:

```python
workers = [
    fact_checker.id,
    {"type": "agent", "id": copy_editor.id, "version": 4},
]
```

The replacement block, with `advisor_model` holding the model that the old advisor entry used:

```python
multiagent = {
    "type": "multiagent_20261001",
    "subagents": {"type": "enabled", "predefined_agents": workers,
                  "inline_agents": {"type": "disabled"}},
    "advisor": {"type": "enabled", "model": advisor_model},
    "workflows": {"type": "enabled", "predefined_agents": workers,
                  "inline_agents": {"type": "disabled"}},
}
system = ("You edit manuscripts. For a manuscript with many chapters, "
          "start a workflow run that checks them in parallel.")
```

**The workers move unchanged.** Entries from `agents` go into `subagents.predefined_agents` in the forms they already had, whether a bare ID string or a pinned version.

**The advisor leaves the list.** It becomes its own `advisor` member. Had the advisor been the sole entry, the agent would be one that does its own work, and both `subagents` and `workflows` would be `{"type": "disabled"}`.

**Workflows are enabled.** Dynamic workflows let the agent start background runs of many agents, and a migrated agent normally gets them. The exceptions are an owner who does not want workflows or who needs cost kept low. Because they are on here, the `system` line that says when to start a run travels in the same update, and sessions need a budget.

**Everything goes in one `agents.update()`.** The type change swaps out the full block, and omitted members fall to their defaults. Forgetting `workflows` would leave it on.